**A conversation about Claude Opus and Terminal-Bench 3**

*Two engineers are reading Anthropic's terminal-agent results before choosing a model.*

**Ines:** Can I put these pass rates next to the public Terminal-Bench leaderboard?

**Tom:** No. Terminal-Bench is a public benchmark for agents that work in a terminal, and Anthropic's runs of August 27 to 28, 2026, used version 3.0. They aren't comparable with the leaderboard. They aren't comparable with the Claude Opus 5.5 system card either, since those figures are Terminal-Bench 4.0 results from Claude Code at `max` effort.

**Ines:** Where did these runs happen, then?

**Tom:** On Claude Managed Agents, at `high` effort. The agent didn't get the platform's built-in tools. It got two custom ones, a shell and a file editor, which the evaluation harness executed in each task's own container. Otherwise the platform stayed at its defaults for external accounts.

**Ines:** How much data sits behind each score?

**Tom:** There are 74 tasks, and each model ran them twice, so a score is a raw pass rate over 148 attempts. One run alone swings by 5 to 11 points.

**Ines:** On 74 tasks, that's roughly four to eight tasks changing outcome.

**Tom:** About that, so keep it in mind when two scores are close.

**Ines:** And the bill?

**Tom:** Claude Opus 4.7, Claude Opus 4.8, and Claude Opus 5 each spent $8 to $15 USD per task. Anthropic took the usage records and re-priced every request at list prices, using the 5-minute prompt cache lifetime.

**Ines:** Did anything cut attempts short?

**Tom:** Claude Opus 4.7 ended 11 of its 148 attempts at its output cap.